A logistics company's shipment-email parser was written against Claude Sonnet 4, and a sister service uses Claude Sonnet 4.5. The developer on call plans to keep both running on a single cloud while preparing an upgrade. That plan doesn't match where the two models survive.

Both are retired, each with a different exception. Claude Sonnet 4.5 remains on Amazon Bedrock, specifically `bedrock-runtime`. For Claude Sonnet 4, the exception is Claude Models on Google Cloud (Google managed).

The two share the same numbers: a context window of 200K tokens, up to 64K output tokens, and base pricing of $3 for input and $15 for output per million tokens. The latest Sonnet, Claude Sonnet 5.6, costs $2 and $10 and offers a 1M-token context window with 128K max output, so both services could consolidate on it.